# Questions engineers ask about Claude Tag authorization server connections

**What credentials for our systems does Claude end up holding?**
None that are long-lived. Claude trades a short-lived identity token for an access token from your OAuth 2.0 authorization server, and Agent Proxy keeps each access token only until it expires.

**Does the console test our server when we connect it?**
No. The console's probe, called the connection check, runs when a gateway is connected. Token endpoints don't get it.

**Then what is the subject check?**
That is your server's job, performed on every identity token: confirming that the token belongs to your organization. The token's `sub` claim supplies what you need. It opens with `wimse://identity.anthropic.com/org/<your organization ID>/agent/` and closes with the ID of one agent, which is Claude's identity in one Slack channel.

**Where do we find the subject for a particular channel?**
Open the channel's **Advanced** tab and copy the full subject from there.

**Will that subject stay the same?**
Not always. Agent IDs change. Deleting and recreating a Slack channel is one event that produces a new ID.

**How does our server verify the signature?**
It fetches Anthropic's signing keys from the JSON Web Key Set at `https://identity.anthropic.com/agents/jwks.json`, the address given as `jwks_uri` in the discovery document. The server therefore needs network access to `https://identity.anthropic.com`. Use the token's `kid` to pick the key, and permit only the ES256 algorithm.

**A token arrived with a `kid` that isn't in our cached keys. Do we reject it?**
Fetch the key set again first. Rejection should come only after that refetch.